**Worked example: setting up a product launch from Claude Cowork**

A project lead is preparing a product launch and uses the official monday.com plugin for Claude Cowork, found in the Claude plugin marketplace at claude.com/marketplace/plugins/monday-com. The three requests below are taken word for word from the examples on the plugin's listing.

The first request asks for the structure that the launch will run on:

> "Create a project tracker for the product launch with groups for Planning, In Progress, Review, and Done"

It specifies four groups, one for each stage of the work. With a tracker requested, the lead turns to a single piece of work:

> "Add a high-priority task to the tracker, assign it to me, and move it to In Progress"

That sentence holds three actions: adding the task, assigning it, and moving it. In Progress is one of the four groups named in the first request. The lead then wants a way for people to ask the designers for assets:

> "Build a request form for the design team - project name, deadline, and type of asset needed"

Here the request names three fields for the form to collect.

Each of these steps creates or changes something in monday.com, so reading alone would not be enough. The listing states that the plugin has full read and write access, and that this access runs through OAuth, the authorization method that secures the connection. The tracker, the task and the form all rely on the write side of that access.